**Q: What's inside `multiagent_20261001`?**

Three read-only attributes sit under `multiagent.multiagent_20261001` in the `anthropic_beta_agent` data source of the Anthropic Terraform provider (public beta), which looks up a Claude Managed Agents agent by `agent_id`:

- `advisor` reports whether the session's primary thread can consult an advisor model.
- `subagents` reports whether the agent can spawn session threads.
- `workflows` reports whether the agent can start workflow runs.

The block is one of two attributes under `multiagent`, the agent's multiagent orchestration configuration; the other is `coordinator`. All three attributes are read-only, so the data source reports them for the retrieved agent and does not accept them as inputs. When the agent is single-threaded, `multiagent` itself is null.